**Reviewing a Rust PR that adds Bedrock bearer token auth for `us.anthropic.claude-opus-4-6-v1`. The author left out any version header and says token plus region is enough. True?**

Not for that model. With Anthropic's Rust SDK, calling a model numbered 4.6 or lower on Amazon Bedrock, including Claude Opus 4.6, also requires the `anthropic-version` header set to `bedrock-2023-05-31`. The complete builder looks like this:

```rust
use anthropic::platforms::bedrock;

let client = bedrock::ClientBuilder::from_env()
    .auth(bedrock::Auth::ApiKey("your-bearer-token".into()))
    .region("us-west-2")
    // Required for models numbered 4.6 or lower
    .default_header("anthropic-version", "bedrock-2023-05-31")
    .build()?;
```

In your review, confirm three calls on `bedrock::ClientBuilder::from_env()`: `.auth(...)` wrapping the token in `bedrock::Auth::ApiKey`, `.region(...)`, and `.default_header(...)`. Ask the author to add the third.